The infringement-triage skill, found in the ip-legal plugin of Anthropic's claude-for-legal repository, works within the jurisdiction scope set for each triage. It does not evaluate jurisdiction-specific defenses that fall outside that scope. When the facts cross borders, the skill tells Claude to flag that foreign-law analysis is required.